`delete` on `client.beta.sessions` removes a Claude Managed Agents session when given that session's ID, passed positionally in the Ruby SDK. It is separate from `client.beta.sessions.resources.delete`, which detaches a single resource from a session, and from `client.beta.environments.delete`, which targets an environment. The method belongs to the SDK's beta namespace.

```ruby
client.beta.sessions.delete(session.id)
```